**Do the old slash shortcuts need rewriting?**

Ben's team has typed `/deploy` in Claude Code for a long time, backed by a Markdown file a former colleague wrote. He has heard there is a newer way to build such shortcuts and fears a weekend of migration.

The old file is a custom command, and skills are the recommended successor to custom commands. A skill is a `SKILL.md` file containing instructions, knowledge, or a workflow. These two files both create `/deploy` and work the same way:

```
.claude/commands/deploy.md
.claude/skills/deploy/SKILL.md
```

Existing command files continue to work, so Ben can leave `.claude/commands/deploy.md` where it is and his teammates keep typing `/deploy`. For the rollback shortcut he plans to add, he follows the recommendation and writes `.claude/skills/rollback/SKILL.md`, which gives the team `/rollback`.